`isSessionStatusTerminated()` is the Anthropic Java SDK check for the terminated status event on a Claude Managed Agents session stream (beta namespace). When it returns true, the loop breaks with no further condition. It is one of two exits: the other is an idle event whose stop reason is not `requires_action`, the reason that means the session is waiting on the client.

```java
if (event.isSessionStatusIdle()) {
    if (!event.asSessionStatusIdle().stopReason().isRequiresAction()) break;
} else if (event.isSessionStatusTerminated()) {
    break;
}
```